A patient who comes in for suture removal gets Z48.02 as the first-listed diagnosis, meaning the code for the reason for the visit. Orthopedic aftercare or hardware removal (Z47.x) and a scheduled wellness exam (Z00.0x) work the same way, because the Z-code leads when an outpatient visit is for aftercare, screening or follow-up. A problem-focused visit does not carry Z00.0x, which is reserved for an encounter that really is a scheduled physical. These ICD-10-CM rules appear in the icd10-cm-skill of Anthropic's Claude for Healthcare plugin.